A validation script for a character role-play app on the Claude API assumes that whenever Anthropic keeps a message past its normal retention window, a record of a person reading that message must exist too. The script raises an error on any unpaired record.

That assumption doesn't hold in Access Transparency, the feature that reports Anthropic's access to covered content through the Compliance API Activity Feed. A `cmek_preserve` event is written whenever content is preserved, whether a human reviewer or an automated safety pipeline started the preservation. Preservation ordinarily follows human review, but the event reflects that the content's retention state changed, independent of who changed it. It is the one event type automated processing can trigger; `anthropic_access` events record human views only.

The script should drop the pairing rule. Both types carry the same fields, so one parser handles both.